**Tutorial: a small command-line status script for the Claude API in PHP**

This script prints two things with the Claude API PHP SDK: each listed model with its context window, and two rate-limit headers. It assumes that `$client` is an `Anthropic\Client`.

**Step 1: print the models.**

```php
foreach ($client->models->list()->pagingEachItem() as $model) {
    $detail = $client->models->retrieve($model->id);
    echo $model->id, ' ', $detail->maxInputTokens, "\n";
}
```

`list()` returns a page. The `pagingEachItem()` call is what turns it into a sequence of all models; with that call removed, `foreach` would yield pages. Had the script needed the current page alone, `getItems()` would be the choice. Inside the loop, `retrieve()` loads one model by ID, and its `maxInputTokens` is the context window.

**Step 2: print the rate-limit headers.**

```php
$response = $client->messages->raw->create([
    'model' => 'claude-opus-5-6',
    'maxTokens' => 1024,
    'messages' => [['role' => 'user', 'content' => 'Hello']],
]);

echo $response->getHeaderLine('anthropic-ratelimit-requests-remaining'), "\n";
echo $response->getHeaderLine('anthropic-ratelimit-tokens-reset'), "\n";
$message = $response->parse();
```

Headers belong to the HTTP response, and `->raw` is how the PHP SDK exposes that response, since `withRawResponse()` isn't part of it. The parameters go in as a single array with camelCase keys, which differs from the named arguments used elsewhere. The last line converts the response into the message that an ordinary call would have returned.

**Step 3: adapt it for a beta.** Replace `$client->messages->raw` with `$client->beta->messages->raw` and add a `'betas'` key to the same array. The header reading and `parse()` work the same way.